The product spec for a comic-book scripting tool promises, "Every request gets an answer, because a second model steps in." The developer removed the screen for declined requests after enabling server-side fallback on the Claude API, one of the ways to retry a refused request on another model. A writer soon hits a refusal anyway.

The promise was too strong. Server-side fallback excludes some refusal categories and never retries them, so configuring it doesn't guarantee an answer.

The tool still needs a path for `stop_reason` equal to `refusal`. On that path the developer reads `stop_details.category` and looks it up in the refusal categories reference, which says which categories server-side fallback never retries and what to do instead. A manual retry on another model is appropriate only if the category allows it. Exclusion is one of several possible causes, and the most common is that every model declined.